**Our dashboard role on Claude Platform on AWS should fetch a batch's metadata but never its output. Possible by picking the right IAM actions?**

The action names don't give you that split. One action, `aws-external-anthropic:GetBatchInference`, authorizes both the batch metadata route and the batch results route. Allowing it authorizes both reads, and denying it blocks both:

```json
{
  "Effect": "Deny",
  "Action": "aws-external-anthropic:GetBatchInference",
  "Resource": "*"
}
```

With this statement attached, the dashboard role can't retrieve results, but it also can't read a batch's metadata. Creating batches and listing them are governed by different actions, `CreateBatchInference` and `ListBatchInferences`, which this Deny doesn't name.